**Writing a server path for the MCP client on Windows**

A Windows user launching a server through the TypeScript Model Context Protocol (MCP) client of the "Build an MCP client" tutorial has to pay attention to the separators in the path. For a server stored under `C:` in a `projects/weather/build` folder, a correct command is:

```bash
node build/index.js node C:/projects/weather/build/index.js
```

Those who prefer backslashes double each one, writing `C:\\projects\\weather\\build\\index.js`. The rule for Windows is to use either forward slashes or escaped backslashes.